An internal report that lists why each investigation ended may have blanks if it draws only on the Case bucket. Anthropic's Safety Case files, the investigation requests of Enterprise Frontier Safeguards (beta), can show `status.type` as `closed` next to a `null` `status.reason`. To fill those blanks on Claude Platform, look up the same Safety Case through the interface that never omits the reason, which is the Safety Cases API.